Siobhán owns a hardware shop, has connected none of her software to Claude, and wants a start-of-week summary, a reorder list and some reports. Three commands in Anthropic's Small Business plugin have gates she can already meet with exported files or nothing at all.

`/monday-brief` needs no connector (a link from Claude to a business tool) and degrades gracefully, so she can run it today. `/restock` starts with Shopify, Square or a CSV; a spreadsheet export is an accepted way in. `/report-pack` is just as flexible, starting with any one data connector or a CSV.

If Siobhán later connects a Shopify or Square store, `/restock` can start from that connection instead of a file.